A complete picture of the certificate authorities (CAs) on a Claude Enterprise MCP tunnel needs a fingerprint from each install, with no exceptions for one that is shut down or one that shares its cluster or host. Added hosts follow a simple rule: they use whatever CA their first host uses. The engineer gathers these fingerprints in **List the CAs in use**, the opening step of the tunnel check in the compromise response.